**Glossary: ways Claude connects to an MCP server**

**Model Context Protocol (MCP) server.** The server that Claude needs to use, such as one that searches an internal knowledge base. Whether it is private or reachable from the internet decides which entry below applies.

**MCP tunnel.** A path from Claude to a private MCP server. A tunnel's connections originate within your own network, and for that reason your firewall requires no inbound rules. Two products offer MCP tunnels, each to a different audience and with a different release status.

**MCP tunnels on Claude Platform.** The version for apps and agents that developers build with the Messages API or Managed Agents. Its status is research preview.

**MCP tunnels in Claude Enterprise.** The version for an organization's members who do their work in claude.ai. It is available in Claude Enterprise; the research preview label applies to Claude Platform.

**Messages API MCP connector.** The direct route for an app built on the Messages API when the MCP server can already be reached from the internet. No tunnel is involved.

**Claude Managed Agents MCP connector.** The equivalent direct route for an agent built on Claude Managed Agents. An internet-reachable server is attached through this connector instead of through a tunnel.

**Custom connector in claude.ai.** The direct route for people using claude.ai. An MCP server that is already open to the internet is added as a custom connector, and a tunnel isn't used.

The last three entries share one condition: the server is reachable from the internet. The tunnel entries apply when the server is private.